Owen, a freelance Node.js developer, runs `npm test` himself whenever Claude Code reports a task finished, and often finds failures. He would like the suite to be a condition for closing anything.

A `TaskCompleted` command hook does this. Claude Code runs the script when a task is being marked as completed and passes the event's JSON on stdin:

```bash
#!/bin/bash
INPUT=$(cat)
TASK_SUBJECT=$(echo "$INPUT" | jq -r '.task_subject')

# Run the test suite
if ! npm test 2>&1; then
  echo "Tests not passing. Fix failing tests before completing: $TASK_SUBJECT" >&2
  exit 2
fi

exit 0
```

The `jq` call extracts the task's title so that the message can name it. If the tests fail, exit code 2 keeps the task from being marked as completed and feeds the stderr message back to the model. Passing tests lead to `exit 0`. The event supports no matchers, so the suite runs on every occurrence.